**Update and Archive Federation Issuer (Anthropic beta Organization API)**

Update Federation Issuer and Archive Federation Issuer act on an existing federation issuer in Anthropic's beta Organization API. Both are `POST` requests keyed by the issuer's ID, and the `/archive` suffix marks the archiving one:

```
POST /v1/organizations/federation_issuers/{federation_issuer_id}
POST /v1/organizations/federation_issuers/{federation_issuer_id}/archive
```

They require an OAuth access token with the `org:admin` scope and don't accept Admin API keys.